Server-side fallback pricing on the Claude API adds no fee for the feature. Billing works attempt by attempt, where an attempt is one model's run at the request. In this beta, a refused request is retried on another model, and whichever model ran a given attempt sets the rates for it. A billed attempt on `claude-fable-5` costs `claude-fable-5` prices, while the fallback model's attempt costs that model's own prices.